**I set permission policies on my agent's tools. Couldn't a workflow sidestep them by defining its own agents?**

No, the tools keep their permission policies. In Claude Managed Agents (beta), an agent defined by a workflow (a program that the session agent writes to run many agents) is called an inline agent. Its tools, MCP servers, and skills are a subset of the session agent's, so it has nothing that the session agent lacks.

An inline agent gets all of them, but the API doesn't guarantee that, so don't build on the full set being there. For MCP servers, the inline agent uses the credentials that the session resolves for those servers.